"Extension won't install" is one of the troubleshooting cases for desktop extensions, the single-click packages that add local MCP (Model Context Protocol) servers to Claude Desktop. Three fixes apply. The user makes sure the latest version of Claude Desktop is running, downloads the extension file again in case it is corrupted, and verifies that the disk has enough free space for the installation.